Getting a refused Claude Managed Agents session moving again means clearing its stuck work item and closing its open tool call. In openshell-policy, the operator's API credential is used to read each covered work item, force-stop any left in `stopping`, and send `user.interrupt`; every step gets a `release` ledger entry, and afterwards the next message runs. Because a refused session has no worker, the interrupt loses nothing. The sessions are located from `refused` entries, which `agentpolicy stopped` records with the environment, as only the worker's route lists work items. All of this is done by `agentpolicy resume`.